Priya, a controller at an architecture firm, closes the books monthly. She asks for Claude costs up to 23:59:59 on the last day, and at quarter end she hopes to fetch three months at once.

In the Claude API's legacy cost report, `GET /v1/organizations/analytics/cost_report` (Claude Enterprise plan, `read:analytics` scope), the optional `ending_at` is exclusive, so midnight on the next month's first day expresses her intent:

```
GET /v1/organizations/analytics/cost_report?starting_at=2026-03-01T00:00:00Z&ending_at=2026-04-01T00:00:00Z
```

A `starting_at` or `ending_at` in the last second of a minute, such as 23:59:59, counts as the start of the next minute. Left out, `ending_at` becomes the earlier of now and `starting_at` + 31 days. A range spans at most 31 days, so a quarter needs several requests. Newly built integrations go to `GET /v1/organizations/analytics/cost`.